**Recoloring the Code tab without writing code**

You can restyle the Claude Desktop Code tab by describing colors in plain words. In a local session there, on Claude Code v2.1.324 or newer, type a request such as `make a mod that makes the app cream in light mode and dark brown in dark mode`. Next come Claude Code's prompts about the generated files and hot reloading; respond to them to approve. New colors appear at the moment the result loads, and any tweak is another message to Claude naming the change. What Claude builds from your description is a colors mod.